The Windows message loop is the fix that the Zoom plugin's Windows Meeting SDK quick reference gives for an authentication timeout, and it points to `windows-message-loop.md` for the details. The loop is also half of the remedy for callbacks that do not fire. The other half is verifying that `SetEvent()`, which sets the event listener, is called first, before SDK actions such as `SDKAuth`:

```cpp
AuthServiceEventListener* authListener = new AuthServiceEventListener(&OnAuthComplete);
authService->SetEvent(authListener);
authService->SDKAuth(authContext);  // Now callbacks will work
```